**What passing the binder-gauntlet PD-L1 sample means**

The binder-gauntlet sample README in anthropics/life-sciences sets out what a pass on its PD-L1 target shows. It proves three things on the user's side: their tools, their `TOOLS.md` (the file telling Claude how to call each tool on their machine) and their reading of the rubric. The README adds the limit directly: "it is not an accuracy estimate for anything else."